**Q: Who writes MCP Servers? Do they all have to come from Anthropic?**

They don't. Anyone can create a Model Context Protocol (MCP) server implementation. An MCP Server is a wrapper around an outside service that provides pre-built tools for Claude to use, and the companies running those services often build official ones themselves. As an illustration, AWS might release its own official MCP Server containing tools for its various services. Authorship isn't limited to providers, though: another developer could create an MCP Server for a service such as GitHub, and you can write one too.